**Where Claude Code looks for a marketplace file**

A Claude Code plugin marketplace is defined by a file named `marketplace.json`, and a marketplace source is the object that tells Claude Code where to fetch that file. The directory that contains `.claude-plugin/` is the marketplace root, and relative plugin sources resolve from it. The field that locates the file depends on the source type, and `path` has three distinct meanings.

For a `github` or `git` source, `path` is the location of the marketplace file inside the repository. When it is omitted, Claude Code uses `.claude-plugin/marketplace.json`. These two types also accept `sparsePaths`, an array of directories for a sparse checkout, such as `[".claude-plugin", "plugins"]`. Running `claude plugin marketplace add --sparse` sets that field. A further field, `skipLfs`, is accepted on both types and does nothing.

For a `file` source, `path` points at the marketplace file itself. Claude Code reads the file where it sits and treats the directory two levels up as the marketplace root, which is why the file belongs at `<root>/.claude-plugin/marketplace.json`.

For a `directory` source, `path` names the marketplace root, meaning the directory that holds `.claude-plugin/marketplace.json`, not the file and not the `.claude-plugin` folder.

A `url` source has no `path` at all. Its `url` field is a direct link to the `marketplace.json` file, and that single file is all Claude Code downloads. As a result, the plugins listed in a marketplace fetched through a `url` source can't use relative-path plugin sources.